"Let's try it on staging and roll back if we dislike it," suggests a developer on a bank's internal slide-drafting tool. His list of experiments for the staging workspace includes enabling safeguards and attaching the team's own encryption key.

One side effect has no rollback. Access Transparency records Anthropic personnel access to the data it covers, and it can't be turned off once it's on. On Claude Models on Google Cloud (Anthropic managed), and on Claude Platform, it turns on for one workspace at a time after any of these actions:

1. Turning on Enterprise Frontier Safeguards (EFS, in beta) for the workspace.
2. Attaching a customer-managed key to it.
3. Turning off Anthropic Human Review for it.

Either of his experiments alone would permanently enable Access Transparency on staging. Companies that offer EFS to customers follow different rules in the organization carrying that traffic.